**Is the code still good after a refusal?**

Testing a brewery inventory assistant, Anil sees his exchange of the authorization code fail, corrects a value, and resends the same code. He needs to know when that second attempt is pointless.

In Claude Platform OAuth (beta), two failed exchanges at the token endpoint use up the code:

- `invalid_grant` caused by a mismatch between the code and the `redirect_uri` or the PKCE `code_verifier`.
- `invalid_scope` caused by the `billing:attribution` scope having been removed from the app.

After either one, resending the code can't succeed, because an already used code gets `invalid_grant`. The customer has to go through authorization again for a new code.

`unauthorized_client` is different. It means the app isn't set up for this request, and it uses up no code and revokes no refresh token. The code's 5-minute lifetime still applies.